**Q: Can I run Claude Code's `/ultrareview` from a CI job, where nobody is around to type a slash command?**

A: Yes. Claude Code 2.1.120 added a subcommand for exactly that purpose:

```bash
claude ultrareview [target]
```

It runs `/ultrareview` non-interactively, so it works from CI or from scripts. Findings are printed to stdout, and adding `--json` gives you the raw output instead. The exit code reports how the run went: 0 on completion and 1 on failure. A script can read stdout for the findings and check the exit code to learn whether the review completed.